**Rules present from launch and rules that wait**

For an instruction to be in Claude's context from the start of a Claude Code session, with priority equal to `.claude/CLAUDE.md`, write it as a project rule and omit the `paths` frontmatter. Placing a rules folder inside a subdirectory changes the timing, because those files load on demand in the way the subdirectory's CLAUDE.md does. Both kinds are markdown files stored in a `.claude/rules/` directory.